A request with many images or big documents can become too large on Google Cloud's Agent Platform even though its tokens would fit. The cause is a 30 MB ceiling on request payloads, which can be hit first. Token capacity is the other constraint on Claude Models on Google Cloud (Google managed): Claude Mythos Preview and models from Claude 4.6 onward accept 1M tokens, and the remaining Claude models accept 200k. That token capacity is the model's context window.